**Q: I've been reading through the Bedrock agent resource in the Anthropic Terraform provider, and I think the agent toolset lets me set one baseline for every tool and then adjust individual ones. Have I understood that correctly?**

Yes. In the `anthropic_beta_bedrock_agent` resource of the public beta provider `anthropics/anthropic`, the block `tools.agent_toolset_20260401` takes two attributes. The first, `default_config`, is the default configuration applied to all tools in the set. The second, `configs`, is a list of per-tool configuration overrides, which is where you adjust an individual tool such as `bash`. Both attributes are optional, so the toolset can also be written with neither, as in `tools = [{ agent_toolset_20260401 = {} }]`.